**Q: Does each capability of a Claude agent need its own request or client? I want mine to look up a day's events as well as create them.**

No. Put another definition in the same `tools` array that you already send to the Claude Messages API. Every definition has a `name`, a `description` and an `input_schema`, which is a JSON Schema object for the arguments. In Python, if `tools` already contains `create_calendar_event`:

```python
tools.append({
    "name": "list_calendar_events",
    "description": "List all calendar events on a given date.",
    "input_schema": {
        "type": "object",
        "properties": {"date": {"type": "string", "format": "date"}},
        "required": ["date"],
    },
})
```

The new tool takes one required `date` string with format `date`. With both tools available, `claude-opus-5-6` can check the existing schedule before it creates an event.